**Release memo: which regression-triage prompt do we ship?**

Our Claude API app reads incoming bug reports and labels each one "regression" or "not a regression". The eval has 100 labeled reports: 40 positives (real regressions) and 60 negatives. Two prompts were run.

| Outcome | Current | Candidate |
|---|---|---|
| Regression, flagged (true positive) | 32 | 24 |
| Regression, missed (false negative) | 8 | 16 |
| Not a regression, flagged (false positive) | 12 | 2 |
| Not a regression, passed (true negative) | 48 | 58 |

These four cells form the confusion matrix, the natural basis for grading a classification task. From it we report five separate metrics instead of one pass-rate:

| Metric | Current | Candidate |
|---|---|---|
| Accuracy | 80.0% | 82.0% |
| Precision | 72.7% | 92.3% |
| Recall | 80.0% | 60.0% |
| Specificity | 80.0% | 96.7% |
| False-positive rate | 20.0% | 3.3% |

Precision and recall are reported on the positives. Precision is the share of flagged reports that were real regressions, and recall is the share of real regressions that were flagged. Specificity is reported on the negatives: the share of ordinary reports correctly passed.

Had we collapsed grading to accuracy, the candidate would look like a two-point gain. The separate metrics show what accuracy hides. The candidate bought precision by giving up recall, missing 16 regressions instead of 8, and it cut false alarms from 12 to 2.

The eval report keeps each cell in its own column so that the tradeoff is visible and the app's owner can choose a side. The triage lead needs to decide which costs the team more: eight additional missed regressions, or ten additional false alarms.